**Workspaces in a Claude Console organization**

A workspace is a partition inside a single Claude Console organization. It separates four things: API keys, spend limits, rate limits, and usage reporting. The usual layout is one workspace for each team or one for each environment. An organization admin can manage workspaces programmatically with the Admin API, which the Anthropic Python SDK exposes as `client.beta.organization.workspaces` starting with `anthropic` 1.1.0. The Admin API isn't available for individual accounts.